Suppose a Go program asks the Claude API to create a resource and gets back a server error, or loses the connection or times out once the request has gone out. The outcome is uncertain, because the resource might exist despite the error. For some create methods, `client.Beta.Agents.New()` among them, the Anthropic Go SDK hands such an error straight back, even when the response carries `x-should-retry: true`. Only a 429 or an inability to connect gets retried. The developer's next step is to look for the resource first and repeat the call only if it's missing.